One deployment tool serves both the marketing site and the help center of a bicycle retailer, each of which has its own Anthropic workspace. The developer wants a single trust setup for both and wonders how the Claude API decides which workspace a given run belongs to.

With Workload Identity Federation, each federated token is scoped to exactly one workspace, and the federation rule (`fdrl_...`) determines how it is chosen. A rule enabled for a single workspace yields tokens scoped to that workspace. A rule enabled for all workspaces, or for more than one, requires the exchange request to set `workspace_id` to one of them; otherwise the exchange fails.

The tool must therefore send the marketing or help-center workspace as `workspace_id` on each exchange. The rule's service account also has to be a member of whichever workspace the token targets, or the exchange fails for that reason too.